**Tool permissions of the threat-modeling agent**

`allowed_tools`, `disallowed_tools` and `permission_mode` set what the threat-modeling agent can do in the Claude Cookbook vulnerability detection agent (April 22, 2026, Python Claude Agent SDK). They are arguments of `ClaudeAgentOptions`:

```python
allowed_tools=["Read", "Write", "Edit"],
disallowed_tools=["Bash"],
permission_mode="acceptEdits",
```

`Read`, `Write` and `Edit` together with `acceptEdits` let the agent read the C code and write `THREAT_MODEL.md`. The shell tool `Bash` is blocked. The engagement context appended to the system prompt describes the target as read-only source with no execution.